A plugin skill in Claude Cowork, such as `/financial-statements` from the Finance plugin, is a starting point. It can be customized with a team's own practices, or a finished task can be saved as a new skill:

```
Make what we've done in this task so far into a skill, or edit the /financial-statements skill with my feedback.
```

The customized skill can be shared with teammates, so every business unit's slides carry the same structure, materiality line and framing.